**Why default service accounts don't work with Claude Tag**

An admin who tries to connect Claude Tag to Google Cloud through the default Compute Engine or App Engine service account can't do so, because Claude's console takes only addresses of the form `<name>@<project>.iam.gserviceaccount.com`. The fix is to create a new account for the purpose, in whichever project is convenient. Give it the roles that Claude's work requires, and leave out every permission that would let it create keys or mint more credentials. That account is the dedicated service account of the connection.